**Decision guide: which agent-loop lever fits a Claude API workload?**

Four techniques keep a long agent loop on the Claude API from compounding its cost or filling its window: context editing, compaction, client-side pruning and subagents. Work through these questions before adopting any of them.

*Is the loop deep, with bulky results piling up?* If the profile shows short loops, stop here. None of the four techniques would ever trigger, and the extra machinery would be overhead with no return.

*Is the goal room in the context window?* Context editing, which clears old tool uses or thinking on the server, is built for that. Do not pick it to lower the bill. Each clearing pass rewrites the cached conversation, and in the run that Anthropic measured for its platform docs the feature cost more than it saved.

*Do sessions run long enough to need summarizing?* Compaction is the server-side edit that summarizes the conversation and continues from the summary. Its payoff depends on session length: Anthropic's long measured run got roughly a third cheaper, and its short run saved nothing. Compaction comes in an on-demand form and a token-threshold form, and Anthropic's docs favor on-demand on the platforms that offer it. The Compaction page gives current status and platforms.

*Is one bulky step self-contained?* Hand it to a subagent, a nested loop that takes in the heavy tool results itself and returns a single line to the parent. It can run on a cheaper model. Keep the step in the parent loop when the deciding model needs the intermediate material to judge well, and budget for the subagent beginning with a fresh prefix that shares no prompt cache with its parent.